**Workspace IDs and usage report breakdowns from 2026-09-04**

More endpoints could be sent a workspace ID after the Anthropic TypeScript SDK release of 2026-09-04. Usage reports were extended on that date as well, with two breakdowns for Claude Tag, one by category and one by user. Both features were part of the release numbered 0.124.0.